**I raised the effort setting on Claude Opus 5.5 expecting more commentary between tool calls, and got less. Is something broken?**

Nothing is broken; the relationship runs opposite to what you assumed. On the models that support progress updates, Claude Opus 5.5 among them, higher effort leads Claude to write fewer of these notes. Long chains of tool calls thin them out as well.

Progress updates are short messages about what Claude found and what it does next, shown on the Messages API through the beta setting `thinking.display: "updates"` with the `thinking-display-updates-2026-08-18` beta. If you want more of them, name the moments in your system prompt, such as ahead of the first tool call and at the end of the task.